**How is the advisor billed, and where do I turn on caching for it?**

*My Claude Managed Agents agent runs on `claude-sonnet-5-6` with `claude-opus-5-6` as its advisor. Which rate applies to consultations? I also can't find the `caching` option to set.*

Consultations are billed at the advisor model's rates, so in your setup the `claude-opus-5-6` rates apply. The advisor is the model your primary thread consults mid-turn, and each consultation runs in its own thread. Its tokens appear in that advisor thread's usage and are also included in the session's totals.

You can't find a caching option because none exists in Managed Agents (beta). The `advisor` member of the `multiagent` block has only `type` and `model`, with no `caching` field. Prompt caching on the advisor side is automatic, and you have nothing to configure.